`kubectl exec` against `deployment/cma-server` is how a Kubernetes installation of self-hosted Claude Managed Agents sends a test email. The command runs the binary at `/usr/local/bin/cma-server`, in the `cma-server` namespace, with its `check-mail` subcommand:

```bash
kubectl -n cma-server exec deployment/cma-server -- /usr/local/bin/cma-server check-mail \
  -config /etc/cma-server/config.yaml -to user@example.com
```

Put the recipient's real address where `user@example.com` stands. The output says whether the SMTP server accepted the message. A values file with `earlierNames: true` can change the object and command names, so look up the earlier names before running it there.